**What inputs go into a prompt that reviews eval test cases for defects? I have about 1,200 cases for a Claude API app and can't read them all.**

For a set that large, run one isolated model call per case, at a cost of roughly one cheap-model call each. The auditor needs three things: the case's prompt, its reference (gold) answer, and a description of how the grader decides pass or fail.

```
PROMPT:
{prompt}

REFERENCE ANSWER:
{gold}

GRADER BEHAVIOUR:
{grader_description}
```

Open the prompt by saying that it is auditing a single case from an evaluation suite, and set the threshold explicitly: "Be conservative - only flag when reasonably confident." Adapt the field names to match your eval's schema.